**Q: I'm comparing Anthropic's browser prompt injection numbers from November 2025 and August 2026. Did the way attacks were graded change between the two?**

It did change. When Anthropic reran its initial prompt injection evaluation for the August 26, 2026 Claude in Chrome announcement, the grader model used in November 2025 was no longer available. Anthropic moved to a more capable grading pipeline and combined it with manual review of successful attacks. According to Anthropic, this approach produces fewer false positives. Grading was one of two stated differences between the runs: the November 2025 results were obtained without extended thinking, while the August 2026 results were reported with thinking enabled.